**Q: Users watch my Claude agent work and assume it has frozen. What are my options for filling the silence?**

Show something while it thinks. The Claude API offers two settings for the thinking `display` field: `"summarized"` streams a readable summary of the thinking, and `"updates"` (beta, with the `thinking-display-updates-2026-08-18` header) hides the reasoning but returns the progress notes that Opus 5.5 and Sonnet 5.5 write between tool calls. A third option needs no API setting: a status line naming the running tool, such as "Searching the ledger…".

Sonnet 5.5's `thinking: {"type": "between_tools"}` removes the empty screen differently, by skipping the up-front think instead of showing it. It works only at high effort or below and can cost accuracy, so check it on your evals.